At their first read, the skills `invoice-chase`, `outreach-composer`, `speed-to-lead`, `inbox-manager`, `hiring-screener`, `job-post-builder`, `contract-review` and `proposal-builder` all link to one shared set of four rules about whose documents a connected store holds. Ahead of them comes `grant-rfp-writer`, the skill those rules govern first, because it draws past submissions from Drive or M365. The rules are the tenant-scope rules of Anthropic's Small Business plugin, kept in `small-business/shared/tenant-scope.md`.